`MailboxSettings.Read` is a Microsoft Graph delegated permission available to the Claude Desktop Microsoft 365 connector in Claude for Government. It lets Claude read the member's mailbox time zone, so that dates in requests follow the member's local time rather than UTC. It is not a Default permission: an administrator selects it under **Access** on the **Microsoft 365** card of the Config page, and adds and approves it on the Microsoft Entra app registration.